**Q: All the self-hosted work URLs start with /v1/environments/{environment_id}, so I pass the environment ID as the string argument to every work method in Go, right?**

Only to three of them. The beta group `client.Beta.Environments.Work` in the Anthropic Go SDK has eight methods for an environment's self-hosted work: `Get`, `Update`, `List`, `Ack`, `Heartbeat`, `Poll`, `Stats` and `Stop`.

`List`, `Poll` and `Stats` take `environmentID` as the string after `ctx`. The other five, `Get`, `Update`, `Ack`, `Heartbeat` and `Stop`, take `workID` in that position, even though their paths also contain {environment_id}.

```go
// pollParams: anthropic.BetaEnvironmentWorkPollParams
work, err := client.Beta.Environments.Work.Poll(ctx, environmentID, pollParams)

// stopParams: anthropic.BetaEnvironmentWorkStopParams
stopped, err := client.Beta.Environments.Work.Stop(ctx, workID, stopParams)
```

Since both IDs are plain strings, the Go compiler won't catch a swap.